Responses that a customer places under `review-responses/` in its Enterprise Frontier Safeguards (EFS) S3 bucket can be read and listed through Anthropic's review role, which has no permission to write, alter or delete them. Transcripts are unreadable to that role as well. For its own review files on Claude Platform it has more room: it writes, reads and lists `review-cases/`, and writes into `review-summaries/` and `review-notices/`. In the CloudFormation template this resource is `ReviewRole`, named `anthropic-efs-${RoleDigest}-review` once the `${RoleDigest}` value is substituted.